**Dividing review work between an agent and a skill**

Naming conventions, code formatting, adherence to best practices and framework-specific patterns are validated by a skill, coding-standards, in one sample Claude Code plugin command. The detailed analysis goes to an agent, code-quality-reviewer, whose scope the prompt writes out:

```markdown
Agent will examine:
- Code structure and organization
- Error handling patterns
- Testing coverage
- Documentation quality
```

This division between an agent phase and a skill phase belongs to `complete-review.md`, an example in the command-development skill that ships with the plugin-dev plugin in anthropics/claude-plugins-official.